**Q: My MCP `subscriptions/listen` stream drops whenever nothing happens for a while. Can the server keep it alive without sending fake notifications?**

Yes, with a comment line. In Server-Sent Events (SSE), any line beginning with a colon is a comment and carries no event data. For long-lived streams on the Model Context Protocol (MCP) Streamable HTTP transport, revision 2026-07-28, servers are encouraged to emit one periodically as a keep-alive, for example `:\r\n`. The advice applies in particular to the `subscriptions/listen` response stream, which stays open to deliver change notifications.

The comment keeps intermediaries or client idle timeouts from closing the connection during quiet periods. Clients have an obligation here as well: they must ignore such lines and must not treat them as malformed input.